**Q: Can someone show a full MCP request with a progress token? Can I send it exactly as shown?**

Here is the shape for Model Context Protocol (MCP) version 2026-07-28:

```json
{
  "jsonrpc": "2.0",
  "id": 1,
  "method": "some_method",
  "params": {
    "_meta": {
      "progressToken": "abc123"
    }
  }
}
```

Don't copy it as is, because it is shortened. It leaves out the request metadata that also lives in `_meta`: `io.modelcontextprotocol/protocolVersion`, `io.modelcontextprotocol/clientInfo` and `io.modelcontextprotocol/clientCapabilities`. Every MCP request MUST include the required `_meta` fields, and asking for progress doesn't change that. In practice, `progressToken` goes into the same `_meta` object next to those fields. Replace `some_method` with the method you are really calling.